**Q: Once the cloud setup for Enterprise Frontier Safeguards is finished, is there ongoing work for people on my side, or does it run itself?**

Expect ongoing work. On Claude Platform on AWS, Enterprise Frontier Safeguards (EFS, in beta) uses customer-owned storage, meaning a bucket in your own cloud account. That arrangement requires Anthropic Human Review to be off.

With Human Review off, reviewing Safety Cases falls to people at your organization. You can't leave this to Anthropic while using your own bucket, and customer-owned storage isn't an optional part of the setup; only the customer-managed key is optional. Decide who your reviewers will be during planning, alongside the cloud admin and the Organization Admin who handle the setup.